A platform engineer at a solar-installation company is writing one setup script for her Claude Console organization. It manages workspaces and also service accounts, and she would like a single credential to handle both.

An `org:admin` OAuth token fits. It covers nearly all Admin API endpoints of a Console organization, including the OAuth-only ones, such as service accounts, that reject API keys. The token travels in the `authorization: Bearer` header, and the default SDK client and the `ant` CLI read it automatically from `ANTHROPIC_AUTH_TOKEN`. After logging in with `ant` under a profile named `admin` with that scope, she exports it:

```bash
unset ANTHROPIC_BASE_URL ANTHROPIC_API_KEY
export ANTHROPIC_AUTH_TOKEN=$(ant auth print-credentials --profile admin --access-token)
```

"Nearly all" leaves gaps. The Compliance API's Activity Feed isn't covered by this token and takes an Admin API key. The organization webhooks endpoints also refuse a token bound to a workspace other than the Default Workspace.